A high school teacher, Dmitri, wrote pages of standing directions for his Claude project, covering every unit plan and worksheet variation he could imagine. He is on a Pro plan and wants to leave more room for the actual conversation. The recommended fix is to keep project instructions concise. The context window is the token capacity Claude has for a conversation, and short instructions help make the most of it. Claude performs best when project instructions cover three things: general context around the project, key guidelines, and Claude's role. For Dmitri, that could be a line about the course, a few grading rules and a statement that Claude acts as a lesson-planning assistant. Projects also use retrieval-augmented generation (RAG), which loads only relevant content into the context window when Claude works with larger amounts of information.